A warehouse-robot console executes every tool request that its agent emits, including ones that an operator should approve first. It needs a rule for what to do with each call.

The TypeScript reference custom tool loop for Claude Managed Agents (beta, SDK 1.19.0 or later) uses the state that it has tracked for the call, and falls back to the event's `evaluated_permission`:

```typescript
function nextStep(call: ToolCall) {
  const state = states.get(call.id) ?? call.evaluated_permission;
  if (state === "ask") return confirm;
  if (call.type !== "agent.custom_tool_use" || state === "deny" || state === "closed") return;
  if (state === "allow") return run;
  return () => Promise.reject(new Error(`Not running ${call.id}: its permission is ${state}`));
}
```

`ToolCall` is any tool use event, `confirm` prompts a person, and `run` executes the tool. Any tool type can be in the `ask` state, but the client runs only an allowed `agent.custom_tool_use`. Denied and closed calls are skipped. A custom call with any other permission value raises an error.